# Commit message: default to Claude Sonnet 5.5 in the portable agent template

**Summary.** Change the template's default model to `claude-sonnet-5-5` and split two platform options into their variants.

**Background.** The template calls the Messages API and displays progress updates, the short notes that Claude writes between tool calls. The display setting is in beta, and people deploy the template on different clouds.

**Why this default.** Only Claude Sonnet 5.5 and Claude Opus 5.5 support the beta on every listed platform. The narrowest list is Microsoft Foundry (hosted on Azure), where Claude Sonnet 5.6 is the sole addition to those two. The previous default, Claude Sonnet 5.6, is missing from Amazon Bedrock, whose only additions are Claude Fable 5.1, Claude Mythos 5.1 and Claude Fable 5.

**Why the options were split.** One entry per cloud hid real differences in model counts:

| Option | Models listed |
| --- | --- |
| Amazon Bedrock | 5 |
| Amazon Bedrock (bedrock-runtime) | 9 |
| Microsoft Foundry (hosted on Azure) | 3 |
| Microsoft Foundry (hosted on Anthropic) | 9 |

**Model picker fix.** Claude Mythos 5.2 and Claude Mythos 5.1 are removed from the Claude Platform on AWS option, which lists neither for progress updates. Seven choices remain there: Claude Opus 5.6 and 5.5, Claude Sonnet 5.6 and 5.5, and Claude Fable 5.2, 5.1 and 5.

**README addition.** The feature table gains a data-handling row. It states that progress updates are eligible for zero data retention, that restrictions apply to Covered Models, and that the endpoint concerned is `/v1/messages` with `thinking`.